`FederationRuleWorkspace` is the object that the Claude API returns from Add Federation Rule Workspace (`POST /v1/organizations/federation_rules/{federation_rule_id}/workspaces`), the call that enables a workload identity federation rule for a workspace. It has six fields:

- `type`: always `"federation_rule_workspace"`
- `created_at`: the date-time when the workspace was enabled for the rule
- `created_by_actor_id`: a string or null
- `federation_rule_id`: the tagged ID of the rule
- `workspace_id`: the tagged ID of the workspace
- `workspace_name`: a string or null